The settings page of a meeting-notes plugin has a drop-down where users pick a Claude Sonnet or Haiku model. The plugin's action-item list breaks unless the reply arrives as JSON in a fixed shape, so its developer wants the menu to offer only models that can be held to that shape.

The relevant feature is structured outputs, which make Claude's response follow a JSON schema sent with the request. Four Sonnet models and two Haiku models support it.

| Family | Supported model IDs |
| --- | --- |
| Sonnet | `claude-sonnet-5-6`, `claude-sonnet-5-5`, `claude-sonnet-5`, `claude-sonnet-4-6` |
| Haiku | `claude-haiku-5-5`, `claude-haiku-4-5-20251001` |

Those six IDs make up the menu. With the Anthropic Python SDK, the user's choice goes into the `model` argument of `client.messages.parse`, the Pydantic class for action items goes into `output_format`, and the parsed result comes back as `response.parsed_output`.